Whether a person is watching the output arrive decides if one particular latency change suits a Claude API application. With someone looking at the screen, showing the response as it comes in reduces the perceived wait, though the total time improves less. With no viewer, that benefit has no audience and the change need not be raised. The lever in question is streaming, and a proposal to add it should state that its gain is mostly in the felt wait.